Mei is drafting next year's budget. Her company has already committed spending to Anthropic, holds some credits, and is about to start using Gumloop, an AI agent platform on the Claude Marketplace. She needs to know what can pay for what.

Gumloop's linked billing, which is in beta, is open to customers whose Claude Platform organization is billed directly by Anthropic. After such a customer links the organization in Gumloop, Anthropic bills the Claude usage there, and the customer has two ways to pay: use an existing Anthropic commitment, or pay as you go. Two limits affect Mei's figures. Some credits can't be used, so she should not assume that everything the company holds will apply. Any subscription that Gumloop charges is billed separately, so she keeps that cost apart from the Claude usage that Anthropic bills.